**`limit_usd` in `platform_spend_limit_created`**

The `limit_usd` field of the `platform_spend_limit_created` activity holds the threshold of a newly created org-level fixed-dollar spend limit. The activity appears in the feed of Anthropic's Compliance API, returned by `GET /v1/compliance/activities`. Although the name ends in `usd`, the number is in USD cents, not dollars. The field is optional and can be null. The excerpt below describes a limit of $500:

```json
{
  "type": "platform_spend_limit_created",
  "limit_usd": 50000
}
```